**Q: If a Claude Code session ends halfway through the single-agent-loop-kit support-desk plan, does the next session have to start the audit over?**

A: No. The single loop plan from the example's `as-tool` run keeps a Status checklist, and a new session picks up at the first unticked box there. Once those are ticked, it moves to the first unticked item in the worklist. The checklist has two boxes: verdicts agreed with the person (end of step 0), and main eval agreed and baseline measured (end of step 1). Both are ticked and marked agreed 2026-10-09. The first includes `diagnostics` as `as-tool` with the log-filter question still open. The second settled on `evals/golden.jsonl` as it stood, without the two gap tasks.